**Q: I'm new to legal tech. What does Thomson Reuters do with Claude?**

Thomson Reuters uses Claude to power CoCounsel, which is its AI legal platform. Anthropic described this in its December 9, 2025 article "How enterprises are building AI agents in 2026." According to Anthropic, lawyers who once spent hours searching through documents by hand can now access 150 years of case law and 3,000 domain experts in minutes. The article presented Thomson Reuters as one of the organizations seeing results by treating AI agents as a core part of their infrastructure and not as experiments.